**Fable limit reset**

The Fable limit reset is a type of Claude limit reset, an offer occasionally given to eligible plans to restore usage. It returns the weekly usage that the account has spent on Fable models. Weekly usage spent on other models is left where it stands. For accounts that have a five-hour limit, the Fable limit reset also refills that limit completely, and this five-hour refill includes usage spent on models other than Fable.